A company that reports no separate R&D expense may be carrying that spending inside COGS (cost of goods sold) or SG&A (selling, general and administrative costs), and an acquirer learns something from that. To preserve the signal, the Corporate Development tear sheet in S&P Global's plugin, part of the anthropics/financial-services repository, avoids writing "N/A" in the R&D row of its financial table. Claude is directed to enter "Not separately disclosed" there instead.